**`enabled: false` on individual MCP tool entries**

`enabled: false` on an entry in the `configs` array of an `mcp_toolset` disables that one tool. When `default_config` is omitted, the other tools of the Model Context Protocol (MCP) server stay enabled, because Claude Managed Agents (beta) enables all exposed tools by default. The following entry disables `delete_repository` on the `github` server:

```json
{
  "type": "mcp_toolset",
  "mcp_server_name": "github",
  "configs": [{ "name": "delete_repository", "enabled": false }]
}
```